Lazy consensus is the default decision method for Model Context Protocol (MCP) groups under SEP-2149, the group governance and charter template SEP created 2025-01-15. Its rationale gives two efficiency reasons for the choice. First, lazy consensus lets groups decide routine matters efficiently. Second, it reduces the meeting burden on participants. Contested or high-impact decisions are the exception and go to a vote. SEP-2149 has Final status and stands as a historical record of the accepted design.